A webinar producer runs a small Windows program that a developer built for her on the Zoom Meeting SDK. The meeting changes every week, and she has been told to edit a settings file instead of asking for a rebuild. She wants to know what that file should look like.

Her developer followed the `config.json` format from the Meeting SDK Windows reference in the Zoom plugin, a partner-built Claude plugin in Anthropic's knowledge-work-plugins repository. It has five fields, shown here with the reference's sample values:

```json
{
  "sdk_jwt": "eyJhbGciOiJIUzI1NiIsInR5cCI6IkpXVCJ9...",
  "meeting_number": "1234567890",
  "passcode": "abc123",
  "video_source": "Big_Buck_Bunny_720_10s_1MB.mp4",
  "zak": ""
}
```

All five values are strings. That includes `meeting_number`, whose digits stay inside quotation marks, a detail she should preserve when she types a new one. In the sample, `video_source` names an MP4 file and `zak` is an empty string.